A user unsure whether Claude's scientific research tools are active can find out by visiting claude.ai/science, which tells them if Claude Science is on. Members of Team and Enterprise plans have one more step to know about: when they can't add Claude Science to Claude themselves, they should take the request to an Owner.